**Q: Each of our product lines has its own Claude workspace. How do I get a chargeback table out of that, and what should I watch for?**

Group the legacy Usage and Cost API's cost endpoint, `/v1/organizations/cost_report`, with `group_by[]=workspace_id`. For a finer breakdown within each workspace, add `group_by[]=description` to the same request:

```bash
curl "https://api.anthropic.com/v1/organizations/cost_report?\
starting_at=2025-01-01T00:00:00Z&\
ending_at=2025-01-31T00:00:00Z&\
group_by[]=workspace_id&\
group_by[]=description" \
  -H "anthropic-version: 2026-10-21" \
  -H "x-api-key: $ANTHROPIC_ADMIN_KEY"
```

Watch the default workspace: its usage and costs come back with `workspace_id` set to `null`. A join against your list of workspace IDs won't match those rows, so map `null` to the default workspace explicitly. Also remember that costs are decimal strings in cents and that Priority Tier costs aren't included in this endpoint.